**I've used a fair number of connectors. I'm guessing the MyChatBot one has the usual get and list tools for chats, clients and stats?**

It does. The MyChatBot connector for Claude, which builds and runs a business's MyChatBot AI sales agent, includes these `get_` tools:

```
get_chat
get_chat_messages
get_client
get_follow_up
get_integration
get_order_stats
get_usage_summary
```

It also includes four `list_` tools:

```
list_assistants
list_channels
list_chats
list_clients
```

For chats you have `get_chat`, `get_chat_messages` and `list_chats`, and for clients `get_client` and `list_clients`. MyChatBot's listing says you can use the connector to read any customer conversation, see your newest leads, and get the week's orders, revenue and the channels they came from.